**Finding out why a spend limit deletion failed**

When a request to delete a spend limit fails, the Claude API may return one of its general HTTP errors or an error code specific to the beta Delete Spend Limit endpoint, `DELETE /v1/organizations/spend_limits/{spend_limit_id}`. Both of the specific codes share HTTP status 403, so the status alone does not tell them apart. The code itself sits in the response body, nested under `error` and then `details`, at `error.details.error_code`.